**Decision Guide: Relay Trouble in Agent Battle**

In the Agent Battle workshop (anthropics/cwc-workshops), the participant's Minecraft bot connects outbound to an event server, and the cloud agent reaches the bot through that connection. The workshop's `/cwc-fix` command sorts failures of this link as follows.

**Does the relay status request answer?** The health check sources `.env.setup` and requests `${RELAY_URL%/}/p/${RELAY_KEY}/status`. With no `RELAY_URL`, or a failed request, it prints "(no .env.setup — run ./setup.sh first)". The same check probes the event server at `${LEADERBOARD_URL:-http://localhost:8888/api}/leaderboard`.

**Is the bot reachable locally while the status reads `"connected":false`?** Then the bot's outbound WebSocket to the event server is down. The `[relay]` lines in `/tmp/mc-bot.log` tell which case applies.

- *Lines reading `reconnecting in Ns`.* The bot is retrying on its own. Test the event server with `curl $EVENT_URL/api/config`. If it is up, allow about 30 seconds, and if the link has not returned, run `./setup.sh --restart`.
- *The message `superseded by another registration`.* Setup was run on two machines sharing one copied repo or key. Minting a new key on this machine resolves it:

```bash
rm .relay-key && ./setup.sh --restart
```

**Does `$EVENT_URL/api/config` fail altogether?** An unreachable event server belongs to the facilitator, who restarts it from their hosting dashboard. Nothing on the participant's machine needs fixing, so Claude should tell the participant to flag the facilitator. Once the server is back, the bot reconnects automatically.